**If the parent feature is excluded from HIPAA, do notifications inherit that?**

*Reading about Claude Managed Agents and its HIPAA status. Webhooks feel like a separate add-on I set up in the Console, so do they get judged on their own?*

They don't. Webhooks, the notifications Anthropic sends to your endpoint when a major state change happens, are a sub-feature of Claude Managed Agents and share its status: not eligible for HIPAA. That exclusion is written to cover every Managed Agents sub-feature, so registering a webhook endpoint in the Claude Console doesn't place it in a different category. Note as well that Managed Agents webhooks are in beta, on both the Claude API and Claude Platform on AWS.